**Per-attempt failure labels**

Per-attempt failure labels record why an eval attempt on a Claude-powered app failed. There are four: refusal, harness-or-serving error, timeout and genuine failure. They exist because averaging every zero into one score mixes unlike problems. A safety refusal is not a capability failure, and an attempt killed by the harness is neither of the two. With the labels in place, refusal-zeros are reported separately from capability-zeros.